# Worked example: one history, four Claude models

A conversation on the Claude Messages API ran first on Claude Opus 5, then on Claude Fable 5.1, then on Claude Opus 5.6. The application kept each assistant turn's thinking blocks, which carry the model's reasoning, and now considers two destinations. With several switches behind it, the history is evaluated one producing model at a time.

**Destination: Claude Fable 5.2**

- The Opus 5 blocks are read. Among models with preserved thinking, Opus 5 and Opus 5.5 blocks are readable by Fable 5.2, Mythos 5.2, Fable 5.1, Mythos 5.1, Opus 5.6, Opus 5.5 and Sonnet 5.6, with Sonnet 5.5 and Haiku 5.5 left out.
- The Fable 5.1 blocks are read. Within that same set of models, thinking from Fable 5.1, Mythos 5.1, Fable 5 and Mythos 5 is usable only on Fable 5.2, Mythos 5.2, Fable 5.1 and Mythos 5.1.
- The Opus 5.6 blocks are dropped, since no other model with preserved thinking reads them.

If Fable 5.2 then answers and the conversation returns to Opus 5.6, that new reasoning carries over. Opus 5.6 is the one model besides Fable 5.2 and Mythos 5.2 that reads blocks from that pair.

**Destination: Claude Opus 5**

Opus 5 accepts thinking only from itself and from the older group of Opus 4.8, Sonnet 5, Haiku 4.5 and earlier Opus, Sonnet and Haiku models. It keeps its own blocks and works without the Fable 5.1 and Opus 5.6 ones.

In both cases the application sends the whole history. The API drops unreadable blocks for that request without an error and doesn't bill them. Which model pairs are compatible doesn't vary by platform.